Early stopping in long agent prompts and verification on coding tasks are two items for a coding-agent developer to review when replacing Claude Haiku 4.5 with Claude Haiku 5.5. Prompting the newer model also differs in JSON output with your own tools, search, effort levels, safeguard refusals, mid-turn user messages, and system prompt adherence in chatbots. Anthropic's guide to the full set of eight differences is called "Prompting Claude Haiku 5.5."